**When I ask Claude Tag to do something in a channel, it runs as me and gets logged under my name, doesn't it?**

Only in one case. In channels, Claude Tag acts as itself, and each action it takes as itself carries the service-account identity rather than the identity of the person who asked. In Slack it posts as the Claude app, on code the author is the Claude GitHub App, and in every other connected service the action appears under the service account created for the connector.

The exception is a task that uses a member's personal connectors. Those run with that member's permissions and are recorded under that member's name. Your name appears in the record that way when the task used your personal connectors.